An application that opens a session and then talks to it on Claude Models on Google Cloud (Anthropic managed) passes two different IAM checks. Opening the session with `POST /v1/sessions` is the only thing `sessions.create` allows. Every `POST /v1/sessions/{session_id}/events` that follows, any update through `POST /v1/sessions/{session_id}`, and each added, changed or removed session resource requires a second permission, found in `roles/claude.user` and `roles/claude.admin` but absent from `roles/claude.viewer`. Its name is `sessions.update`.